The crawler was supposed to be a one-hour job. An engineer at a weather-data company wrote it to walk the Claude Platform documentation site and collect links, so that the team's chat bot, powered by a language model, could tell which documentation pages exist. Two days later he is still filtering out navigation clutter.

A published index covers what he was trying to assemble. The file llms.txt is an LLM-optimized index of the Claude Platform documentation, meaning that it is prepared for large language models (LLMs) to read. Its location is https://platform.claude.com/llms.txt.

He retires the crawler and has the bot read that address. Because llms.txt is an index, it serves a different role from a guide. If the bot also needs a concise API guide meant for Claude, the API primer for Claude ingestion is at https://platform.claude.com/docs/en/claude_api_primer.